The team behind a chemistry tutoring app wants to trace each flagged conversation back to a student account and to the environment that sent it. Their script compares the workspace value against a list of `wrkspc_` IDs and never finds a match.

The files come from Enterprise Frontier Safeguards (beta) on Claude Platform. A Safety Case asks the team to investigate some messages, and a Transcript is the JSON copy of one of them. In a Transcript, `workspace_uuid` holds the workspace's UUID, not the ID that starts with `wrkspc_`, which explains the failed comparison. The field is `null` when the message names no workspace, so the script needs a branch for that too.

For the student, they read `request.metadata.user_id`. The Transcript's `request` includes the `metadata` parameter that the app sent. One exception applies: for a Claude Managed Agents session, that field holds the session's ID instead.